**The `auto` permission policy in Claude Managed Agents**

`auto` is a Claude Managed Agents permission policy that lets the server evaluate each tool call. It is written as:

```json
{"type": "auto"}
```

The value is valid anywhere a `permission_policy` is accepted. That includes a toolset's `default_config`, which applies to all its tools, and an individual `configs` entry, which overrides one tool. Both placements work on the agent toolset (`agent_toolset_20260401`) and on an `mcp_toolset`, which exposes a connected MCP server's tools. A custom tool, which your application executes, can also carry it.